**Retrying refusals from a language with no Claude SDK**

Some programs reach the Claude Messages API through raw HTTP requests because their language has no SDK. They can still have refusals retried on another model, since the API can do the work inside the original call. The program adds the `fallbacks` field and sends the `server-side-fallback-2026-07-01` beta. The same approach serves apps that want a single round trip, want no model list to maintain, or want one tested model as the successor. The feature is server-side fallback, currently in beta.